Anneke maintains her company's LLM gateway, and she built it to accept tokens whose audience is the gateway itself. Company sign-in is configured for Claude Code, but the tokens arriving have the client ID as their audience.

The field that controls this is `bearerTokenType` in Claude Code's managed `inferenceIdpOidc` setting, available in v2.1.347 or later. It chooses which token Claude Code sends to the gateway. The default, `"id_token"`, has the client ID as its audience, which matches what Anneke sees. The alternative, `"access_token"`, has the gateway as its audience. Choosing it makes the `scopes` field required:

```json
{
  "inferenceIdpOidc": {
    "clientId": "YOUR_CLIENT_ID",
    "issuer": "https://login.microsoftonline.com/YOUR_TENANT_ID/v2.0",
    "bearerTokenType": "access_token",
    "scopes": "openid profile email"
  }
}
```

A gateway that expects the client ID as the audience can leave `bearerTokenType` unset.